No folders or files get uploaded, and none get deleted, when a Claude Cowork project created from a local folder becomes part of the user's Claude account. They remain on the computer, as do the sessions run there earlier, which Claude Desktop continues to list under the project. Claude Desktop carries out this move of local projects automatically for Pro, Max, and Ultra plans, and for Team and Enterprise users once Chat and Cowork unified is on.